The new-breakout quick start in the anthropics/agent-sdk-workshop repository (Anthropic's Agent SDK workshop) creates a breakout, an agent folder under `02-breakouts/`, in about 5 minutes. It has four steps: copy the template, edit the Python file `config.py` to pick tools and write a prompt, add some JSON to the `data/` folder, and run the breakout.

```bash
cp -r extend/_template 02-breakouts/my-agent
# Edit 02-breakouts/my-agent/config.py — pick tools, write a prompt
# Drop some JSON in 02-breakouts/my-agent/data/
./workshop breakout my-agent
```